# Required and optional fields in a batch request's `params`

`params` holds the Messages API creation parameters for one request in a Claude Message Batch (`POST /v1/messages/batches`). Three fields are required: `max_tokens`, `messages` and `model`. Optional fields include `cache_control`, `container`, `diagnostics`, `inference_geo`, `metadata`, `output_config`, `service_tier`, `speed`, `stop_sequences`, `stream`, `system` and `thinking`. The example uses `MODEL_ID` as a placeholder for a model name.

```json
"params": {
  "max_tokens": 1024,
  "messages": [{"role": "user", "content": "Hello, Claude"}],
  "model": "MODEL_ID"
}
```